A grant-writing tool streams a long draft that takes 4 minutes to finish. The user reads for two minutes and asks for a revision. The developer counted only those two idle minutes and is puzzled that the shared background text was processed from scratch.

With prompt caching on the Claude API, which reuses a processed prompt prefix, the clock starts earlier than she assumed. A cache entry's lifetime is measured from the start of the request that writes or reads it, not from the end of the response. Generation time therefore uses up the lifetime. Under the default 5-minute lifetime, a response that streams for 4 minutes leaves about 1 minute for a follow-up request to start and reuse the prefix. Her revision began about six minutes in. If that window is too tight, the 1-hour cache duration is available at additional cost.